Priyanka, a freelance developer, has been hired by a tutoring company to connect its booking tool to Zoom. She knows which API calls she plans to make, but she wants one place that tells her which permission goes with each call.

The Zoom plugin in Anthropic's knowledge-work-plugins GitHub repository, kept under `partner-built/zoom-plugin`, has such a lookup. The plugin is a Claude plugin for planning, building and debugging Zoom integrations, and its OAuth skill carries a reference file at `skills/oauth/references/granular-scopes.md`. That file pairs Zoom API endpoints with the granular OAuth scopes, or permission strings, that they need. For example, "Get a Managed Room" appears beside `crc:read:room:admin`.

The file names Zoom's own page as where its tables come from: https://developers.zoom.us/docs/integrations/oauth-scopes-granular/. Priyanka can find each planned endpoint in the tables and copy the scope written next to it.